Pilot users keep calling the help desk with the same question: Claude Code shows a short string of letters and digits and asks whether to trust it, and they have nothing to compare it with.

The help desk lead explains that this is the gateway certificate check. The first time each user connects from a device to the Claude for Government gateway, Claude Code (in early access there) displays the first 16 characters of the SHA-256 fingerprint of the gateway's TLS certificate.

Administrators supply the reference value. The agency's Anthropic representative provides the expected fingerprint, and it should be published to users with the rollout and again when the certificate is renewed. Users ignore colons and letter case when comparing, so `AB:12` and `ab12` count as the same characters. On a network that inspects TLS connections to the gateway, users see the inspection's certificate fingerprint instead.